In a Claude for M365 bootstrap response, `otlp_resource_attributes` must be a JSON string. An object or an array is not a valid value. The response below points the add-in at an OpenTelemetry collector and labels one user's spans with that user's ID and team:

```json
{
  "otlp_endpoint": "https://otel-collector.example.com",
  "otlp_resource_attributes": "enduser.id=alice@example.com,team.name=platform"
}
```

The string holds comma-separated `key=value` pairs. The add-in ignores this key when users sign in with a Claude account.